A product manager at a language-tutoring startup opens an eval dashboard and sees "0.31" in large type. She cannot tell whether that is good, which model produced it, or when it was built. The engineer made the page himself during a Claude hillclimb, the process of improving a prompt over rounds of scored variants.

Custom hillclimb and eval pages, meaning those written in addition to the builder's `report.html`, should say what they are at the top. The header gives the flow, cases x reps (the number of eval cases and the repetitions of each), the grader and the model, including whichever of those exist yet. It also gives the build time and one plain sentence on what the page shows. A score needs two more statements: what it measures and which way is better. Here that could read "share of replies with grammar mistakes; lower is better."